**After a detour to Claude Opus 5.5, does returning to Claude Fable 5.1 trip the prefix check, since blocks were dropped in between?**

It doesn't. The prefix check of preserved thinking fails a block when `system`, `tools`, or an earlier message changes, and a dropped block isn't counted as a change. The Claude API never modifies your messages: it skips unreadable blocks for that request only. Both models' blocks therefore stay valid. In the sequence Claude Fable 5.1, Claude Opus 5.5, Claude Fable 5.1, the last request has Claude Fable 5.1 reading its own earlier blocks again, plus the block that Claude Opus 5.5 wrote during the detour. The only way a switch loses reasoning for good is if your code deletes the thinking blocks.